An open interactive connector, a live app that a connector displays in Claude, can be changed by asking Claude. The user types the request in the conversation input, whether to modify something, refine a result or navigate to a different context, and Claude can interpret it and update the interface accordingly. Claude can only take actions that the connector's developer has made available. The user approves these actions the same way as any connector's actions.